Someone building on a Sonnet or Opus model who wants to show users a summary of Claude's thinking can check the model ID against this set. On the Sonnet side, `claude-sonnet-4-6`, `claude-sonnet-5`, `claude-sonnet-5-5` and `claude-sonnet-5-6` qualify. On the Opus side, so do `claude-opus-4-5-20251101`, `claude-opus-4-6`, `claude-opus-4-7`, `claude-opus-4-8`, `claude-opus-5`, `claude-opus-5-5` and `claude-opus-5-6`. Each of these supports streaming thinking summaries on the Claude API.